How can a scientist get AI help with an analysis of sensitive data and never share that data? How does one request an answer whose code, assumptions and sources are visible for checking? And after delegating an entire workflow, how does one test whether the output deserves trust? These three skills are the stated learning goals of AI Fluency for Scientists (beta) on Claude Academy.